**Q: I set `clear_at: "next_user_message"` expecting my reminder to last until the human types again. It stopped having an effect after one tool call. Bug?**

That is the defined behavior. In the Claude Messages API beta for turn-scoped system messages (header `mid-conversation-system-clear-at-2026-08-21`), a `role: "system"` message with `clear_at: "next_user_message"` renders, meaning that the model receives its text, only while no `role: "user"` message comes later in `messages`. The rule looks at the role and ignores who wrote the content. A user message made up entirely of `tool_result` blocks counts, so returning your tool output ended the reminder's scope. To keep it in view through a client-side tool loop, append it again after each message that carries tool results.